Investigators running a device trial need to develop their own appropriate definition of a serious adverse event (SAE), because the device regulations do not supply one. An unanticipated adverse device effect may be made part of it, although the SAE concept is broader than that definition. This guidance for device studies is given by the NIH/FDA clinical protocol template, which the clinical-trial-protocol skill in Anthropic's anthropics/healthcare GitHub repository includes as an asset.